Anthropic's regional contact and reporting routes for Claude cover the EU, the UK and Australia. "Designated point of contact for users in the EU" explains how to find the single point of contact under the DSA. "Report a concern" tells UK users how to report non-compliance with UK OSA duties, including illegal content safety duties, content reporting obligations, freedom of expression and privacy, and Anthropic's use of proactive technology in breach of its Terms of Service. "Report a Concern: Australian DIS Standard compliance" covers reporting non-compliance with the DIS Standard and the role and functions of the eSafety Commissioner.